# Leaf pictures from disk, from a link and from a form

A garden centre's plant-identification service, written in Rust, gets pictures three ways: files saved by staff, links pasted by customers, and base64 strings (image data encoded as text) from a web form. The developer keeps passing the wrong number of arguments.

The Anthropic Rust SDK (beta) has an `ImageBlockParam` constructor for each case. `from_bytes()` and `from_base64()` take the data first and a media type second, for example `Base64ImageSourceMediaType::Png`. `from_url()` takes the URL alone. A file on disk is read with `tokio::fs::read` and handed to `from_bytes()`:

```rust
let leaf = tokio::fs::read("leaf.png").await?;
let question = MessageParam::user([
    ImageBlockParam::from_bytes(leaf, Base64ImageSourceMediaType::Png).into(),
    ImageBlockParam::from_url("https://example.com/photo.jpg").into(),
    ImageBlockParam::from_base64("iVBORw0KGgo=", Base64ImageSourceMediaType::Png).into(),
    ContentBlockParam::text("Are these the same plant?"),
]);
```

The resulting message goes to the Claude API through `.messages([question])` on the request builder.